**Q: Plain text in a deployment's initial user message: where is it in `anthropic_beta_deployment`?**

A: Look under `initial_events.user_message.content.text`. In the Anthropic Terraform provider's `anthropic_beta_deployment` data source, `initial_events` lists the events sent to each session immediately after creation, and the `content` of a user message is an array of content blocks. A text content block has exactly one attribute, a read-only String also named `text`, which holds the text content. The word therefore appears twice at the end of the path, once for the block and once for its value: `initial_events.user_message.content.text.text`.